# Research-fed and model-fed charts compared

Task 4 (Chart Generation) of the initiating-coverage skill in Anthropic's anthropics/financial-services repository draws some charts from a written research document and others from a spreadsheet. The Task 1 company research is organized in named parts, so charts built on it point to a heading. The Task 2 financial model is an Excel workbook, so charts built on it point to a tab, and sometimes to a row or breakdown within it.

**From the Task 1 research**

| Chart | Part of the research used |
|---|---|
| chart_05 Company Overview | Company Overview |
| chart_06 Key Milestones | Company History |
| chart_07 Org Structure | Management Team |
| chart_08 Product Portfolio | Products & Services |
| chart_09 Customer Segmentation | Customers & Go-to-Market |
| chart_15 Market Size Evolution | Market Opportunity (TAM) |
| chart_16 Competitive Positioning | Competitive Landscape |
| chart_17 Market Share | Competitive Landscape |
| chart_18 Competitive Benchmarking | Competitive Landscape |

TAM stands for total addressable market.

**Selected charts from the Task 2 model**

| Chart | Tab used |
|---|---|
| chart_02 Revenue Growth | Income Statement, Revenue row |
| chart_03 Revenue by Product (mandatory) | Revenue Model, product breakdown |
| chart_04 Revenue by Geography (mandatory) | Revenue Model, geography breakdown |
| chart_13 Operating Metrics | Multiple tabs: Income Statement and Cash Flow |
| chart_14 Scenario Comparison | Scenarios, with Bull, Base and Bear cases |

The five company-profile charts, 05 through 09, each match a different part of the research, while Competitive Landscape alone feeds three charts. In the model, the Revenue Model tab feeds both mandatory revenue breakdowns, and chart_13 reads from more than one tab.